**Q: Claude Code won't open and says something about "deniedModels". What triggers that?**

You see it when a `deniedModels` list in your organization's managed settings blocks the model that the Default option resolves to, along with every fallback it could step down to. A session starting on Default exits with a message like this one, which names the blocked default model:

```text
Claude Code can't start: your organization's managed settings block the default model (claude-opus-5-5) in "deniedModels", and none of the models they allow can be used as the default instead. Ask your administrator to update "deniedModels" or "availableModels".
```

Only the managed policy can fix it. Pass the message to your administrator, since your own settings files can't widen a managed `deniedModels` or `availableModels` list.